**Should my retry logic expect an error when a conversation carries thinking blocks produced by another account that has since lost its good standing?**

No error comes from that situation. The Claude API can drop a thinking block that another account produced once that account is no longer in good standing, but the request itself still goes through. What you lose is the reasoning: the model writes its answer without the dropped block. To see what happened, check `input_transformations` in the response, which lists the thinking blocks the API dropped or let through.

This behavior covers requests to Claude Fable and Claude Mythos models, Claude Opus 5.6, Claude Opus 5.5, Claude Opus 5, Claude Sonnet 5.6, Claude Sonnet 5.5, and Claude Haiku 5.5.